Mei-Ling, a developer productivity analyst, wants to find out which of Claude Code's tool calls are slow. Her first attempt used a stopwatch script, and the numbers were useless because they counted the minutes that engineers spent deciding whether to approve an action.

Claude Code supplies a cleaner figure to hooks, which are handlers that it triggers on events such as tool use. Since version 2.1.119, the inputs to `PostToolUse` and `PostToolUseFailure` hooks include a field named `duration_ms`. It holds the tool execution time, and it excludes both permission prompts and PreToolUse hooks.

Mei-Ling can have her hook read `duration_ms` from its input and log it. Registering for both events lets her record failed calls alongside the others. Time spent waiting on a person's approval, or in a hook that ran before the tool, stays out of the measurement.